Before Python code can send a request to Claude on Google Cloud's Vertex AI, it needs a client object that has been given a region and a Google Cloud project ID. The Anthropic Python SDK, installed with its `[vertex]` extra, supplies a class built for this platform, `AnthropicVertex`:

```python
from anthropic import AnthropicVertex

client = AnthropicVertex(region="global", project_id="your-project-id")
```

The two keyword arguments are `region` and `project_id`. Swap the placeholder string for the ID of your own project, then make requests with `client.messages.create`.